Before launching a travel-planning chatbot, an engineer reviews failure modes. A declined response from Claude can include a token that the retry sends along for credit, and she worries that a rejected token would leave a traveler with no answer. She starts sketching a wrapper to guard against that.

The Claude SDKs' beta refusal fallback middleware already accounts for this. When it retries a refused request on a fallback model, it sends the credit token in best-effort mode:

```json
{"mode": "best_effort"}
```

With `mode` set to `"best_effort"`, a token that fails doesn't fail the retry, so her wrapper isn't needed for that case.

Credit tokens depend on the `fallback-credit-2026-07-01` beta. Go and PHP always send it, and it's the default of the `betas` option in Python, TypeScript, C#, Java, and Ruby.